**Persistent threads (Claude Managed Agents multiagent sessions, beta)**

A persistent thread is one that stays usable after its subagent has reported back. In Claude Managed Agents, every thread in a multiagent session works this way; a thread is the isolated event stream in which one agent runs. The coordinator, the agent doing the delegating, can return to a subagent it called earlier and send it a follow-up. That subagent still has its prior turns, so the new message continues the same conversation.